At the end of an internship, Oskar has to hand back his Ubuntu laptop with its security settings as he found them. Months ago he changed something under `/etc/apparmor.d` so that Claude's shell commands could be confined.

What he added was an AppArmor profile for bubblewrap, used to get Bash sandboxing in Claude Code running. Leaving it there has an effect beyond Claude Code, since other programs can use bubblewrap to bypass Ubuntu's restriction on user namespaces until the profile is gone. A single command undoes the change:

```bash
sudo rm -f /etc/apparmor.d/bwrap /etc/apparmor.d/disable/bwrap-userns-restrict
```

The first path is the profile that Oskar created. Deleting the second path re-enables Ubuntu's own `bwrap-userns-restrict` profile, if he had disabled it. After running the command, he restarts the computer.